Keeping sandboxes away from a Kubernetes cluster's own addresses relies on a list of excluded ranges, and such a fixed list cannot name a cluster's IPv6 ranges, which are usually global addresses. For that reason self-hosted Claude Managed Agents sandboxes get no outbound IPv6 at all. An operator looking for a switch to enable it will find none in the `cma-sandboxes` Helm chart.